**Q: Is a `claude://` link just a shorter way to write `claude-cli://`? I want to send a teammate something that drops them into a session on our remote dev box.**

No, they are two different URL schemes handled by two different apps. A `claude-cli://` link is a Claude Code deep link, and it always opens a terminal session locally, on the computer where it was clicked. Claude Desktop handles its own `claude://` links.

For your case, Claude Desktop is the one to look at. It supports shareable links that open a Desktop session on a remote machine over an SSH connection. A Claude Code link such as `claude-cli://open` would start a session on your teammate's own computer instead.